On Tuesday an admin at a catering company added a menu-planning plugin through claude.ai. On Wednesday it had vanished from the events team's Claude setup in Slack. The culprit was a sync script that had read the plugin list on Monday and sent that saved copy two days later.

This follows from how updates work in the Claude Tag API, a beta for Claude Enterprise organizations only. A Claude Tag Bundle gives Claude tools in attached Slack channels and workspaces, and updating its plugins overwrites the entire list. Any plugin missing from `plugin_ids` is removed, even one that somebody added in claude.ai after the script's read. An empty list clears out every plugin.

The fix in the Python SDK is to call `client.beta.organization.claude_tag.bundles.plugins.retrieve` for a fresh list and build the `update` request from that result, with an ID added or left out.